**`max_tokens` and `system` for a one-letter answer on `claude-opus-5-6`**

On `claude-opus-5-6`, `max_tokens` covers thinking tokens too, so a one-letter multiple-choice request sets it to `1024`, not `1`. Java and PHP name the limit `maxTokens`; C# and Go use `MaxTokens`. This model rejects a prefill (a final `assistant` message), so the Messages API request sends only a `user` message, and the `system` prompt tells Claude to reason in its thinking and reply with the letter alone. In Python:

```python
message = anthropic.Anthropic().messages.create(
    model="claude-opus-5-6",
    max_tokens=1024,
    system="Answer with only the letter of the correct option. Work it out in your thinking first. The reply is plain text with no Markdown and holds nothing but the answer.",
    messages=[
        {
            "role": "user",
            "content": "What is Latin for ant? (A) Apoidea, (B) Rhopalocera, (C) Formicidae",
        }
    ],
)
```